Analytics Chat is a Claude Enterprise tool that gives admins natural language answers about cost. Anthropic counts it among the ways to track and report spend, alongside the analytics dashboard, the spend report CSV export and the Analytics API. It is also one piece of the lightweight setup that Anthropic says a single admin can turn on the same day to keep spend visible.